**Does Claude Fable 5.2 delegate to subagents a lot? Budgeting question.**

*We run an agentic coding product and want to forecast cost per session.*

There's no fixed rate. The amount of work Claude Fable 5.2 passes to subagents (helper agents that take on pieces of a task) varies with your harness, meaning the code and prompts around the model, and with the tasks themselves. For a product like yours, the prompts matter: in an agentic coding setting where they invite delegation, Claude Fable 5.2 hands work off readily. Include that in the forecast, because subagents can make up a large share of a session's cost. Set expectations for subagent use in your prompts.